MAX_GAINS and MAX_LOSSES are two TRES Finance cost basis strategies that order lots by their cost. MAX_GAINS sells the lowest-cost lots first, which maximizes realized gains. MAX_LOSSES sells the highest-cost lots first, which maximizes realized losses, and the tres-cost-basis skill in the TRES Finance plugin for Claude Code associates it with tax-loss harvesting. Both are values of the `CostBasisStrategy` enum.